Full coverage is the condition for blocking tool execution from a PHP loop around the Claude API's beta tool runner. When Claude's message contains three tool calls, your reply needs three `tool_result` entries, sent in a user turn after the assistant turn. Pushing nothing but the assistant turn does not stop anything. This move is called a take-over, and PHP performs it with `pushMessages`:

```php
$runner->pushMessages(['role' => 'assistant', 'content' => $message->content], ['role' => 'user', 'content' => $toolResults]);
```